# Review of a contribution plan for the MCP specification repository

A developer who is not a member of the `modelcontextprotocol` GitHub organization drafted the plan below for the Model Context Protocol (MCP) specification repository and asked a colleague to look it over.

```text
1. One branch: fix a specification bug and reword a versioned guide
2. Edit the files in the newest dated folders
3. Open a pull request from my fork
4. File an issue here about a bug in an MCP SDK
5. File an issue about a vulnerability I noticed
6. File an issue asking how to use a feature
```

**Line 1.** Split this into two. Each change should stick to a single concern.

**Line 2.** The dated folders contain released versions, so they are the wrong target. Put the specification fix in `docs/specification/draft/` and the guide fix in `docs/docs/draft/`.

**Line 3.** Pushing to a fork is fine, and so is pushing to a working group repository where you have write access. Opening the pull request is not something a non-member can do here. Link your branch in the issue or Discord channel where you raised the change, then ask a member or maintainer to open a pull request that credits you.

**Line 4.** Move it. The specification repository takes issues about bugs, typos and unclear text in the specification or docs. A problem with an SDK or tool is filed in that SDK's or tool's own repository.

**Line 5.** Don't file this as an issue. MCP vulnerabilities are reported privately.

**Line 6.** Drop it. Spam led the project to stop accepting usage questions in its repositories, and it asks people not to post them there.